**For the quarterly executive briefing on our AI pilot, I assume leadership only wants hard numbers and we should drop the user stories. Correct?**

Anthropic's Enterprise AI Transformation Guide advises otherwise. It says that quarterly executive briefings should include qualitative feedback alongside quantitative metrics, and it names user testimonials and specific use cases as material to bring. So the user stories stay in, next to the numbers. The main task of the briefing, in the guide's description, is to synthesize the pilot's findings into strategic recommendations. These briefings are the least frequent part of the suggested review cadence, which also includes stakeholder reviews with weekly dashboards and monthly business reviews.